**Questions and Answers: Credentials and the Anthropic Terraform Provider**

The Anthropic Terraform provider (beta) manages Claude Platform resources as code. These answers cover whose credentials it uses and how to keep them aimed at the right place.

**Why does the source address matter?** A provider runs with access to your Anthropic credentials, so one installed from an unofficial address could read them. The single official address is `anthropics/anthropic`, and `terraform init` fetches it from the Terraform Registry:

```hcl
terraform {
  required_providers {
    anthropic = {
      source = "anthropics/anthropic"
    }
  }
}
```

**Which login does it use at a terminal?** It uses the one saved by `ant auth login`. That command of the `ant` CLI stores your login in a profile, meaning a named configuration file, and the provider reads that profile.

**Can something take priority over that login?** Yes. If your shell exports `ANTHROPIC_API_KEY` or `ANTHROPIC_AUTH_TOKEN`, that variable wins. Clear it with `unset`.

**What stops a run against the wrong organization?** The `organization_id` argument does. With it set, each plan checks that the credentials belong to that organization and refuses to continue if they don't:

```hcl
variable "organization_id" {
  type = string
}

provider "anthropic" {
  organization_id = var.organization_id
}
```

**Where is the ID, and how does it reach Terraform?** Look on the Organization settings page in the Claude Console, or run `ant auth status` and read it from the output. Then export it before `terraform init`, `terraform plan` and `terraform apply`, substituting your own value:

```bash
export TF_VAR_organization_id="00000000-0000-0000-0000-000000000000"
```